`.deleted` and `.archived` webhook events for one Claude Managed Agents (beta) resource can show up in reverse, with the deletion arriving first. Delivery order carries no guarantee of matching the order in which things happened. Session events behave the same way: even when an outcome was produced first, `session.status_idled` may arrive ahead of `session.outcome_evaluation_ended`. Base your application's state on the resource you fetch, and draw no conclusions from arrival sequence.